**Risk register: EFS application choices that don't simply reset**

Scope: an application for Enterprise Frontier Safeguards (EFS, in beta) through Anthropic's Verification Portal. Legacy ZDR means Legacy zero data retention, and Covered Models are the models that require data retention.

**Risk 1: A linked cloud account gets the wrong label.** While you link an account, the portal can ask whether it is for internal use or customer use. Correcting the answer afterward can take a support request. *Control:* confirm the account's real use first.

**Risk 2: An organization becomes Customer use without a plan.** Any product for people outside your company counts as **Customer use**, promptable offering or not, and the data retention exemption doesn't reach it. (In a promptable offering, outsiders prompt the model and get open-ended responses.) You can't reverse the setting yourself once the organization gets it in Finish setup. *Control:* choose how the product will use supported Covered Models under Legacy ZDR before then. One route is to accept separate terms, which the portal offers after approval once an organization is set to **Customer use**; a promptable offering may pass this access only to eligible customers. The other is to ask your account team or Anthropic support for the same access without those terms, which is open only to companies with no promptable offering.

**Risk 3: Temporary retention outlasts the wait.** Without an exemption, Covered Models work only with data retention. An organization with Legacy ZDR can turn on 30-day retention for a workspace, where Anthropic retains prompts and responses, and the setting persists after approval. *Control:* assign someone to change it at https://platform.claude.com/data-controls/retention.

**Risk 4: A government agency begins a business check too soon.** *Control:* if the portal asks for one, talk to the account team or Anthropic support before starting.